A coffee-subscription company ends its contract with an email vendor and wants the agents working right now to lose that vendor's key without being restarted. In Claude Managed Agents (beta), credentials are kept in vaults, and archiving or deleting a vault or a single credential removes the secret from running sessions with no restart.

Three limits apply. The removal can take time, so allow for a delay. The sessions keep running, so send each one the `user.interrupt` event as well. And if the agent already used the secret to fetch a token, such as a login token from the vendor, that token stays in the sandbox after the secret is gone. When there is a chance that the key was exposed, also rotate it at the service that issued it, which here is the email vendor.